Someone who wants Claude to work directly with spreadsheets kept in Google Sheets needs a connection between the two. The work in question falls under three verbs: reading the sheets, analyzing them, and updating them. In the Claude marketplace, the plugin that supplies this connection is named Google Sheets, and it is added through the "Add to Claude" link on its page.